**Comparing the Tool Names of the Asana Connector for Claude**

The Asana connector, listed in the Claude marketplace, names 15 tools on its page. Sorting them by first word shows how they differ.

| First word | Count | Tools |
|---|---|---|
| `get` | 10 | `get_status_overview`, `get_items_for_portfolio`, `get_portfolio`, `get_portfolios`, `get_project`, `get_projects`, `get_task`, `get_tasks`, `get_user`, `get_workspace_users` |
| `create` | 2 | `create_project_preview`, `create_task_preview` |
| `search` | 2 | `search_tasks_preview`, `search_objects` |
| `update` | 1 | `update_task` |

Among the ten `get` tools, three pairs differ only by a plural ending: `get_portfolio` and `get_portfolios`, `get_project` and `get_projects`, and `get_task` and `get_tasks`. Portfolios have a third tool, `get_items_for_portfolio`. The two user tools break the singular and plural pattern, since `get_user` is accompanied by `get_workspace_users`. The status tool `get_status_overview` has no partner.

Both listed `create` tools end in "_preview". The two search tools are split on this point: `search_tasks_preview` has the ending, and `search_objects` does not. In total three names end in "_preview".

Only one listed name starts with `update`, and it is `update_task`. Counting it, five listed names refer to a task or tasks: `create_task_preview`, `search_tasks_preview`, `get_task`, `get_tasks` and `update_task`. Projects appear in three names, which are `create_project_preview`, `get_project` and `get_projects`.